Four points accompany performance figures in one template disclosure for advisors: earlier results guarantee nothing about future ones, investing carries risk that includes possible loss of principal, the figures are net of fees unless the text says otherwise, and a benchmark appears for comparison although nobody can invest directly in an index. Firms are told to adapt the wording to their approved language. This is the performance template in the July 2026 SEC compliance checklist of Anthropic's Claude for Financial Advisors plugin.